While waiting on a report about a zoning dispute, a municipal attorney notices that Claude's messages discuss the legal question and say nothing about how progress is tracked. The communication rules of the `cocounsel-legal:deep-research` skill, part of the CoCounsel Legal plugin, call for exactly that. They tell Claude always to speak about the research itself and to leave out the mechanics.

The skill lists what Claude must never mention to the user: tool calls, tool-call budgets, polling, status checks, internal limits, conversation IDs, the `percent_complete` progress field, or any other implementation details. If Claude needs to pause for any internal reason before the Westlaw Deep Research run completes, the skill says not to explain why. Claude is to let the user know that research is ongoing and that a report will be completed soon.